**Can a sandboxed command read SSH keys or cloud sign-ins on Windows?**

Keys and sign-ins can sit in a dot-directory in the profile or in a Windows-specific folder, and Anthropic Sandbox Runtime (srt) covers both when its alpha Windows support makes a profile readable. Windows locations such as `%APPDATA%\gcloud`, `GitHub CLI`, `gnupg`, `terraform.d` and `%LOCALAPPDATA%\heroku` are excluded. So are the profile directories `.claude`, `.ssh`, `.gnupg`, `.aws`, `.azure`, `.kube`, `.docker`, `.terraform.d`, `.wrangler`, `.vercel` and `.netlify`, along with `gcloud`, `gh` and `configstore` under `.config`. All of them are on the grant's list of protected paths, which are never granted and carry a deny for the sandbox group.